**Java keeps generics around for reflection, right? So a `List<Book>` local variable should be enough for the Claude SDK to build a structured outputs schema.**

Only partly right, and the gap matters here. Java retains generic type information for fields, in the class's metadata. In other scopes, type erasure applies, and a local variable is one of those scopes. The Claude Java SDK consequently can't derive a valid JSON schema from a local variable of type `List<Book>`.

A field of the very same type does work. Put the list in a class, for example as `BookList.books`, and derive the schema from that class:

```java
static class BookList {
    public List<Book> books;
}
```

Declare it as a top-level or `static` nested class so that Jackson can instantiate it.